The social-content-engine skill, part of Anthropic's small-business plugin in the anthropics/knowledge-work-plugins GitHub repository, has a gotchas file that sets out a four-step pattern for placing a product photo in a Canva autofill image field (a template's image slot). Claude uploads the photo, polls the upload job until it succeeds, takes the asset identifier from the response, and passes exactly that identifier into the field.

```
POST /v1/asset-uploads
GET /v1/asset-uploads/{job_id}   until status == "success"
extract asset.id
pass asset.id into the autofill image field
```